A URL policy is a check that you write for the beta browser toolset in the Anthropic Python and TypeScript SDKs. The SDK runs it, for example on `navigate`, before passing Claude's call to the driver, which is the code that operates the browser. When none is written, the SDK checks no URL at all. Write one before you run a driver against any browser other than a throwaway one.